**How to pause or reset Claude's memory**

Memory is the Claude apps feature that carries context from chats into later conversations. One toggle switches it on for an account and also leads to both ways of switching it off.

1. Go to Settings > Your Claude. In the older Settings layout, go to Settings > Memory.
2. Find Generate memory from chats. Turning it on enables memory.
3. To disable memory, click the toggle and pick Pause memory or Reset memory.

**If you pick Pause memory,** Claude holds on to what it has stored, including sensitive topics if you had that turned on, but it stops using memory and stops creating new memories. Anything you discuss during the pause stays out of memory even after you resume. Note that unpausing switches on both your memory and sensitive topics memory.

**If you pick Reset memory,** all memories are permanently deleted, and that includes project memories. Once you click "Reset memory," there is no way back, and re-enabling the feature gives Claude a blank start.

**Both choices affect the background review.** On Pro, Max, and Ultra plans, Claude occasionally reviews memory by linking related notes, merging duplicates, and filing outdated lines under a History heading in the same note, without adding facts. Pausing or resetting ends that review. Lines the review removed are normally kept for up to 30 days before deletion, and a restore has to be requested from Anthropic's support team within 14 days. After a pause or reset, those kept lines are usually deleted within a week. Like other deleted data, copies can stay in Anthropic's systems for up to 30 more days, or longer where the law or safety policies require.